A microbiologist studies an unusual organism and fears his project is weak because the findings may not carry over to other species. The Optimization Function Selection skill in Anthropic's bio-research plugin evaluates projects on two-axis frameworks, and one of its key principles is "Either Axis Suffices": a project doesn't need to score well on both axes, only on one. For basic science, the axes are how much was learned and how general or fundamental the object of study is. The skill's Oxytricha germ-line nucleus example has medium generality but high learning and still scores well. Projects high on both axes, such as RNA interference, are described as rare landmarks. The microbiologist can therefore rest his case on how much the work teaches.